To identify what has just arrived in a Claude Messages API stream, a raw HTTP client can read either of two lines, since they agree. One is a label, and the other is JSON whose `type` holds the same name. These are the `event:` and `data:` lines of Server-Sent Events. An identifier of the form `msg_...` shows up at the very beginning, as the `id` of a `message` object (with `"type":"message"`) inside `message_start`.

```
event: message_stop
data: {"type":"message_stop"}
```